**Getting a break profile for a working harness**

A break profile and a set of changes are what a developer receives after putting an existing Claude API harness through a scan, measure, fix, re-measure cycle for reasoning that gets invalidated on preserved-thinking models such as Sonnet 5.5 or Claude Mythos 5.2. Before any scanning, the scope is agreed, a quality bar is set and a baseline is taken. The command that runs this cycle is `/claude-api preserved-thinking-migration`.